A finance partner asks whether reps acted on accounts before the deals were opened, and he is told that the answer depends on one date being available. The roi-attribution skill in the Common Room plugin finds fields by calling `list_objects` with objectType `CustomField`, filter `entityType` eq `<cot_id>` (the object's id from the catalog) and properties `["id","name"]`, first for the Opportunity and then for the Account.

On the Opportunity it looks for stage, amount, type or record type, created date and close date; on the Account it looks for the domain/website field. Without a created-date field, "sourced" timing can't be checked, and the skill tells Claude to say so. Field ids go in `properties` as `cf_…`, and their values come back under `customFields.cf_…`.